Last week Gareth switched his company's Claude add-in so that staff reach Microsoft Foundry with their own work accounts. New hires sign in that way, yet requests from long-time users still arrive carrying the old shared secret. He suspects the deployment failed.

The behavior is expected. In Claude for Microsoft 365, a user who connected to Foundry with the API key before the admin moved to keyless sign-in keeps that connection. Keyless sign-in means authenticating with a personal Microsoft Entra ID token. The add-in goes on sending the stored key until that user logs out. Once the updated manifest has reached those users, Gareth asks them to log out and sign in again, and afterward he regenerates the key. He warns them first that logging out deletes saved Claude for Outlook conversations and writing style.